Three situations rule out plain `mcp-tunnel` when installing a Claude Enterprise MCP tunnel with its Helm chart. A tunnel stack may already be running in a namespace of that name. Under Argo CD, an Application or a previous install's namespace may have claimed it, though reusing your files after a compromise is an exception. Or you may prefer a different release name. In each case, select another install name containing `mcp-tunnel`, and apply it, for this install alone, to the namespace and all commands.